A real relationship, a confound where another factor drives the link, and a quirk of the sample are indistinguishable on a correlation grid. A user who uploads a CSV to Claude at claude.ai, on web or desktop, therefore cannot treat a highlighted cell as a settled finding. Sorting out the explanation happens through further questions in the conversation, and the final judgment belongs to the user. For this reason, the patterns Claude flags in a correlation matrix count as a place to begin.